**Q: Token count for a message on the Claude API. Is it `GET /v1/messages/count_tokens`?**

The path is right, but the HTTP method is wrong. Token counting in the Claude Messages API is a POST request:

```
POST /v1/messages/count_tokens
```

Its job is to count the number of tokens in a Message. It is easy to confuse with its neighbour, `POST /v1/messages`, which is the Create a Message endpoint. That one takes a structured list of input messages with text and/or image content and has the model generate the next message in the conversation. Both endpoints use POST, and the `/count_tokens` suffix marks the one that counts.